`com.anthropic.core.UnwrapWebhookParams` is built with `.body(...)` and `.headers(...)` before a Claude Managed Agents (beta) webhook is verified in the Anthropic Java SDK. The body argument is the request body exactly as it was received, never a re-serialized copy. The headers argument is a `com.anthropic.core.http.Headers` object, filled by `putAll` from a `Map<String, List<String>>`.

```java
import com.anthropic.core.UnwrapWebhookParams;
import com.anthropic.core.http.Headers;

var params = UnwrapWebhookParams.builder()
    .body(rawBody)
    .headers(Headers.builder().putAll(requestHeaders).build())
    .build();
```